**`description` as an output contract for scripts**

`description` in a Claude API tool definition should spell out the output format and schema when the tool is called from code execution through programmatic tool calling. If it states that the tool returns JSON, a supporting model such as `claude-opus-5-6` attempts to deserialize and process the result in code, and more schema detail improves that handling. The Python it writes can look like this:

```python
import json

rows = json.loads(await query_database({'sql': '<sql>'}))
top_customers = sorted(rows, key=lambda x: x['revenue'], reverse=True)[:5]
print(f'Top 5 customers: {top_customers}')
```